An equity research supervisor worries about one scenario: a ratio on a generated company one-pager refuses to reconcile with its inputs, and the wrong figure slips through to clients unnoticed.

For a failed arithmetic validation, the S&P Global tear-sheet skill, published in Anthropic's anthropics/financial-services repository, prescribes two steps. First, Claude attempts to recalculate the metric from raw data. Second, if the result is still inconsistent, Claude flags the metric as "N/A" rather than publishing incorrect numbers.

The skill states its reason directly: "Quiet math errors in a tear sheet destroy credibility." The procedure applies to the checks in Step 3b, such as margins, growth rates, percentage columns and valuation cross-checks. The plugin's README still warns that generated outputs and data are not guaranteed to be correct and should always be verified.